A car dealership group emails the maker of its sales follow-up assistant: "How much did we pay Anthropic through your app last month?" The developer opens the Claude Console expecting to copy a number from the spend column.

That column answers a different question. With Claude Platform OAuth linked billing (beta), **Your spend** on the User profiles page is the app owner's own cost for a profile's requests, before Anthropic applies any credits. A user profile is the record the app created to link that customer.

A request that the dealership pays for raises **Requests** and **Tokens** and adds nothing to **Your spend**. The page displays neither what the customer paid nor the customer's rates. The developer can report the dealership's request and token counts from this page, but not the amount it was charged.